**Code review: Helm values for an MCP tunnel**

The change under review deploys an MCP tunnel on Claude Platform (research preview), so that Anthropic's back end can reach private MCP servers. Its description reads: "Let the setup Job provision credentials, and add a second container for mcp-gateway." It sets this Helm value:

```
setup.enabled: false
```

**Comment 1: the value contradicts the description.** `false` selects External mode, the chart's name for manual provisioning, where no setup component runs. For automatic provisioning, use Managed mode, which is the default:

```
setup.enabled: true
```

**Comment 2: Managed mode has a prerequisite.** Managed mode is programmatic access, and it needs a federation rule carrying the `workspace:manage_tunnels` scope. The setup Job is a Helm pre-install hook that runs the `setup` binary from the `mcp-proxy` image. It authenticates to the Tunnels API via Workload Identity Federation, retrieves the tunnel token, creates a certificate authority (CA) and server certificate locally, and registers that CA with Anthropic. Nobody copies a long-lived secret by hand. That binary also offers `renew-cert`.

**Comment 3: staying on `false` means extra work.** Someone would copy the tunnel token from the Claude Console, generate a CA and server certificate (`openssl` is one option), register the CA in the Console, and supply the token and certificate as secrets.

**Comment 4: drop the extra container.** `mcp-gateway` is another name for the proxy, the routing component whose Helm container is called `mcp-proxy`. Its Helm values sit under `gateway.config.*`, and inside the container its configuration path is `/etc/mcp-gateway/config.yaml`.